The path `/seps/<number>` on the Model Context Protocol (MCP) docs site opens a single Specification Enhancement Proposal (SEP), the kind of document that proposes a major change to MCP. Replace `<number>` with the proposal's number. For instance, `/seps/1850` leads to SEP-1850, "PR-Based SEP Workflow". Every SEP can be reached this way.